Yesterday a customer complained to the help desk, and this morning she received a cheerful upgrade pitch. The head of support at the web-hosting firm asks marketing how to keep that from happening in the next campaign. Suppression rules, the conditions under which an email is not sent, are one answer, and the email-sequence skill includes them in its sequence logic. The skill is part of the Marketing plugin in Anthropic's knowledge-work-plugins repository. It lists three cases: do not send if the recipient is already in another active sequence, has unsubscribed from marketing, or has contacted support in the last 48 hours. The third case applies to this customer, since her contact with support came the day before. The first case holds back an email from someone whom another active sequence is already mailing.